**81,000 tokens rewritten, or none**

Out of 101,000 cached tokens, one kind of mid-conversation change lost 81,000 and kept only the 20,000-token system prompt, while another lost nothing. Both altered the effort level. The lossy one was a change to the request's top-level effort. The one that read everything and wrote zero tokens, just as a request with no change did, was a per-message effort change. Anthropic measured this on October 20, 2026, through the Messages API with the 5-minute prompt cache and automatic caching, on Claude Opus 5.5, Claude Sonnet 5.5, Claude Haiku 5.5, and Claude Fable 5.1.